Claude Code's OpenTelemetry output was extended in two places in version 2.1.300. The `api_request` event gained two fields that split cache writes by lifetime:

```
cache_creation_5m_tokens
cache_creation_1h_tokens
```

Trace spans gained attributes from OpenTelemetry's GenAI semantic conventions. Examples named in the changelog are `gen_ai.provider.name`, `gen_ai.conversation.id`, `gen_ai.tool.name` and `error.type`.